**Case study: a prompt edit that a required check stopped**

Claude Academy's August 2026 example follows Meridian, a fictional consultancy whose prompt reads monthly project reports and returns the project ID, the schedule status and the top risk. An engineer opened a pull request titled "Simplify extraction prompt" that removed two rules. One told Claude to return null when a report gives no top risk. The other had Claude quote the line that the risk comes from before answering.

Opening the pull request triggered the smoke eval, a 10-case subset of the full eval suite that ran on Claude Haiku 4.5. Meridian's GitHub Actions workflow first ran the eval script and saved the output as JSON, then scored it against the threshold, then commented with the results, and finally failed the check. Any CI system able to run the script could have done those four tasks.

The score was 80%, under the lowest passing score of 88%. Cases r041 and r042 were reports with no risk section, and Haiku 4.5 named a risk in both instead of returning null. Results will differ on newer models.

The failed check kept the merge button grey because a branch protection rule made the smoke eval a required check. That rule lives on the branch, not in the workflow file, and a red X without it only warns. After the engineer fixed the prompt and pushed, the run scored 100% and the merge went ahead. No customer saw the broken prompt.

The incident shows the first two of four steps for evals in production: running a few cases on every pull request, and blocking the merge until the pull request passes. The remaining two are running the full suite as one batch and grading a sample of live traffic every night.